After weeks of testing, a developer of a tutoring app has settled on the cheapest model setup that still grades homework correctly, and she wonders whether any savings remain. The Claude Cookbook notebook "Cost Optimization on the Claude API" (August 9, 2026) shows the next step.

Once it has found the Pareto-optimal model and effort setting (Sonnet at medium effort with caching, in its claims-adjudication eval), it keeps that configuration fixed. It then adds levers from four other areas: prompt caching, input token management, agent-loop efficiency and output token management. Each added lever gets two eval trials that record pass count and cost. The rerun matters because results differed. An explicit system cache breakpoint held 10/10 and cut cost from about $500 to $223 and $228 per 10k tasks, while moving the manual into a `read_manual` tool cost about $210 but scored 9/10.